# Questions developers ask about `ANTHROPIC_API_KEY` and Linked billing tokens

Linked billing is part of Claude Platform OAuth, which is in beta. It gives each customer you link an OAuth access token that can bill only that customer. These answers apply to a process that holds such a token while `ANTHROPIC_API_KEY` is also set.

**I exported `ANTHROPIC_AUTH_TOKEN`. Is the customer's token what gets sent?**
Not with the `ant` CLI, and not with an Anthropic SDK client that reads its token from `ANTHROPIC_AUTH_TOKEN`. Both send the API key in place of the token.

**What does that change on the API side?**
The Claude API authenticates the request with the key. The limit that the token provides is gone, so the request is no longer confined to that customer.

**Can an SDK client ignore the stray key?**
Yes. Give the customer's access token to the client when you build it. A client built that way sends the token and nothing else, even while `ANTHROPIC_API_KEY` is set.

**My client sends both credentials. Does the token take priority?**
No. On a request that carries both, the key wins and the request isn't limited to the customer. The Models endpoints are the exception: they can refuse such a request.

**Who pays when the key goes out by accident?**
You, the app operator, pay if the request has only the `anthropic-user-profile-id` header without `bill_to: "user_profile"`, or has neither. The header names a customer, but without the billing policy Anthropic bills the request to you.

**What removes the problem at its root?**
Unset `ANTHROPIC_API_KEY` wherever a customer's access token is in use.